A pharmacologist has pages of notes on ideas, risks and fallback plans, but nothing that he could hand to a colleague as a single story. His labmate is starting from zero and wants to be led through the entire planning process.

The last two of the nine component skills in the scientific-problem-selection skill, from the Bio-Research plugin in Anthropic's knowledge-work-plugins GitHub repository, answer these two needs. Skill 8, Integration & Synthesis, synthesizes the work into a coherent plan. Its output is a Project Communication Package, and its estimated time is 3-5 days, so it suits the pharmacologist. Skill 9, Meta-Framework, orchestrates the complete workflow. It produces a Complete Project Package and takes 1-6 weeks, which matches what the labmate is asking for.